While tidying files for deployment, a build engineer picks up the smaller of two example files for Claude Code. He wonders what it is for, where it belongs, and whether he may trim anything out of it.

The file is `managed-mcp-hipaa.json`, half of the HIPAA settings example in the anthropics/claude-code GitHub repository. Its purpose is to turn MCP off. To use it, he deploys it under the name `managed-mcp.json` and places it beside the settings file, which is `settings-hipaa.json` deployed as `managed-settings.json`.

On trimming, the README gives one direct instruction: "Keep the `mcpServers` key." Whatever else the engineer cleans up, that key stays in `managed-mcp.json`. The renaming is easy to miss as well, since both files carry one name in the repository and a different name once deployed.